**"Add a host": sequence for a Docker Compose install of an MCP tunnel**

"Add a host" extends a Claude Enterprise MCP tunnel to another Docker Compose machine. Meet the Docker Compose prerequisites first, including the host's IP allowlist entry and outbound connections. Then work on the new host in this order:

1. Prepare the deployment directory and `.env`.
2. Copy the first host's files.
3. Protect the TLS files.
4. Store a connect token.
5. Start the stack.

```bash
docker compose up -d
```

Don't run setup or schedule renewal on this host.